**Q: Where does execution start in Claude Code Action, and what happens in what order?**

Claude Code Action, the GitHub Action in anthropics/claude-code-action, has one entrypoint: `src/entrypoints/run.ts`. That file orchestrates the whole run in four stages.

First comes prepare, which handles auth, permissions, the trigger check, and creation of the branch and comment. Next it installs the Claude Code CLI. Then it executes Claude by calling functions from the `base-action/` directory, which are imported directly and not launched as a subprocess. Finally, cleanup updates the tracking comment and writes the step summary.

Two cleanup jobs sit outside `run.ts`: SSH signing cleanup and token revocation are separate `always()` steps in `action.yml`.